**Q: Am I right that Mercer Advisors keeps the human advisor accountable even though its teams use Claude?**

A: Yes, that is how Mercer Advisors describes it. The firm, which says that it builds family offices aligned with client interests, is quoted on Anthropic's Claude for Financial Advisors page saying, "Claude helps our teams to work seamlessly across clients' financial lives, while judgment and accountability stay with the advisor." Mercer Advisors also draws a parallel between the two companies. It says that Anthropic builds AI aligned with human values, and that this shared focus on alignment anchors their partnership.